**Permitting inbound TCP from the WSL2 subnet so Claude Code can reach JetBrains**

When Windows Firewall blocks Claude Code in WSL2 from a JetBrains IDE on Windows, the fix is an inbound TCP allow rule whose remote and local address ranges both match your WSL2 subnet. An Administrator PowerShell session is required. The example uses `172.21.0.0/16`, which you adjust to your subnet:

```powershell
New-NetFirewallRule -DisplayName "Allow WSL2 Internal Traffic" -Direction Inbound -Protocol TCP -Action Allow -RemoteAddress 172.21.0.0/16 -LocalAddress 172.21.0.0/16
```

Restart the IDE and Claude Code once `New-NetFirewallRule` has added "Allow WSL2 Internal Traffic", so the rule applies.